**Why differently worded RAG answers still passed**

An answer can rephrase its reference, restructure it, or add a code example and extra explanation, and still be graded `true`. That happened again and again in one evaluation of a retrieval augmented generation (RAG) pipeline, provided that nothing critical from the reference answer was missing and nothing in the generated answer conflicted with it. The grader behind those verdicts was Claude 3.5 Sonnet, the judge model in the recorded run of the Claude Cookbook's RAG guide published on July 2, 2024, and its criterion was the meaning of the answer.